`retrieve`, under `client.beta.organization.claude_tag.bundles.repositories` in the Python SDK, reads a Claude Tag Bundle's GitHub repositories. Pass the Bundle's `capp_` ID, and one request brings back both lists: `repositories` for write access and `read_only_repositories` for read-only access. The call belongs to the Claude Tag API, a beta for Claude Enterprise organizations only.

```python
client = anthropic.Anthropic()

result = client.beta.organization.claude_tag.bundles.repositories.retrieve(
    "capp_011CZkZjLP1cWxj5EtMmdgbq"
)

for repository in result.read_only_repositories:
    print(repository)
```